Claude Tag, when it triages an escalation in a support team's channel, does three pieces of work. It matches the escalation to earlier tickets, which relies on the team's ticketing tool being connected. It tags the team that owns the issue. It also drafts a first response to the customer. The draft is written for a support agent to send; Claude Tag does not send it.